**Required or Runtime? A Decision Guide for Zoom Video SDK Unity Variables**

This guide sorts the values named in the Video SDK Unity reference of the Zoom Plugin, the partner-built Claude plugin found in the GitHub repository anthropics/knowledge-work-plugins. The reference has a table of five environment variables, followed by a note on one runtime-only value.

**Is it one of the three required variables?** The reference marks `ZOOM_VIDEO_SDK_KEY`, `ZOOM_VIDEO_SDK_SECRET` and `VIDEO_SDK_TOKEN_ENDPOINT` as required. The remaining two table entries, `VIDEO_SDK_SESSION_NAME` and `VIDEO_SDK_USER_NAME`, are labelled as runtime values.

**Does it identify the session?** Then it is `VIDEO_SDK_SESSION_NAME`, which the reference calls the "Session/topic identifier". The workflow of the game or app generates it.

**Does it name a person in the session?** That is `VIDEO_SDK_USER_NAME`, the "Participant display name". Its value is taken from the profile identity held by the game or app.

**Is it the token?** `VIDEO_SDK_TOKEN` is not among the five table entries. The reference lists it separately under "Runtime-only values" and makes two recommendations about it: the token should be short-lived, and the backend should generate it.

Consider a Unity game in which a player joins a video session. The game's own workflow generates the identifier that becomes `VIDEO_SDK_SESSION_NAME`, and the player's profile in the game supplies `VIDEO_SDK_USER_NAME`. The game should not generate `VIDEO_SDK_TOKEN` itself, because the reference assigns that job to the backend. All three are runtime values, with two originating in the game and one on the backend.